**CLAUDE.md in Claude Code**

CLAUDE.md gives Claude persistent instructions and context in Claude Code. What it contains loads at the start of every session, so the guidance is present from the beginning and doesn't have to be typed into each new prompt. It is one of the suggested next steps after a first task in a Claude Code cloud session, alongside configuring cloud environments and setting up cloud scheduled tasks.